**HTTP `429` from the token endpoint**

`429` in reply to a Linked billing token refresh (Claude Platform OAuth, beta) revokes nothing. The customer's refresh token is still the one to use, and you send it to `auth.claude.com` again after a wait. The length of the wait depends on the response. With a `retry-after` header, wait at least as long as it says. Without one, back off on your own schedule before the next attempt.